**`OTEL_LOG_ASSISTANT_RESPONSES` and detailed beta tracing**

`OTEL_LOG_ASSISTANT_RESPONSES` is an environment variable that affects Claude Code's detailed beta tracing. In version 2.1.354 (December 21, 2026), the value `0` gained an extra effect: it also left the `response.model_output` attribute off request spans. Two settings keep that attribute in place, namely unsetting the variable or setting it to `1`.

```bash
export OTEL_LOG_ASSISTANT_RESPONSES=0   # response.model_output is left off request spans
export OTEL_LOG_ASSISTANT_RESPONSES=1   # the attribute is kept
```